**Which scope the Hello World Zoom App adds**

Setting up the Hello World Zoom App, the Express-based example in the Zoom plugin's zoom-apps-sdk quick start, includes a step on the Scopes tab of the app's page in the Zoom Marketplace. Only one scope is listed for that step. Once the Home URL, Redirect URL and Domain Allow List are filled in on the Feature tab, the developer moves to Scopes and adds `zoomapp:inmeeting`.